Sam used to set a phone alarm for the moment his claude.ai usage limit reset, walk back to his desk, and type "continue" into Claude Code. The alarm is unnecessary on Claude Code v2.1.234 or later.

When a claude.ai usage limit stops Claude mid-task, Claude Code waits in the open session and continues the task on its own after the reset. This automatic continue is on by default in interactive sessions signed in with a claude.ai subscription. During the wait, the bottom of the session shows:

```text
Usage limit reached · limit resets 3:45pm
Continuing automatically at 3:45pm · esc to cancel
```

Sam has to keep the session open, since exiting Claude Code ends the wait. Claude Code also doesn't start the wait on its own in some cases, such as a reset more than 24 hours away or a Remote Control session.